Can Anthropic turn down a customer that a platform already marked as eligible for Enterprise Frontier Safeguards (EFS)? It can, and it usually decides within seconds. A customer who was declined, or whose EFS was withdrawn, is served as a customer without EFS, and repeating the mark won't reverse the outcome. The platform recognizes this case on the customer's user profile, where `programs.efs.status` (in C# and Go, `Programs.Efs.Status`) has the value `rejected`.